**Q: When I attach a validation rule to a field in clinical-note-extract, who actually runs it? The subagent reading the note?**

The subagent does not run it. In this skill from Anthropic's anthropics/healthcare repository, the optional `check` key says how the orchestrator, the calling session that coordinates extraction, validates the extracted value afterward. It has the form `{kind, ...params}`, and the orchestrator's validation pass dispatches on `kind` to decide what to do. The worker that extracts from the note sees `check` as part of the schema but leaves it unexecuted. An example:

```json
"check": {"kind": "range", "min": 5, "max": 150, "unit": "%"}
```

Here `range` is the kind, and `min`, `max` and `unit` are its parameters.